An operations engineer at a food-delivery company is moving to a new monitoring backend. He needs to register the new endpoint with Claude Platform, attach the production workspace to it, and delete the old one. His automation holds a Console Admin API key.

These endpoints are OpenTelemetry destinations, managed through the Claude Admin API. Paths follow `https://api.anthropic.com/v1/organizations`:

```text
POST /telemetry_destinations
POST /telemetry_destinations/{destination_id}/workspaces/{workspace_id}
DELETE /telemetry_destinations/{destination_id}
```

All three are sensitive actions, which API keys can't perform by default. Turning on **Allow API keys to perform sensitive actions** isn't enough here. A Console Admin API key still can't add, change, or delete a destination, or change which workspaces it covers, since the key doesn't belong to a user or service account.

He should use an access token with the `org:admin` scope. With the setting on, a key-only tool can use a personal key or service account key scoped to the organization.